Suppose a team runs a helpdesk assistant for property management companies on Amazon Bedrock. They have registered every client company in their Claude API organization and stored the returned IDs, and a pull request that adds the IDs to live traffic is ready to merge. One setup step comes first.

Those records are user profiles, which attribute requests to end customers by a `uprof_` ID. Before an ID is sent from a cloud platform, the cloud side has to be linked to the organization where the profiles were created:

- Amazon Bedrock: link the AWS account.
- Vertex AI: link the Google Cloud project.
- Microsoft Foundry: link the organization that holds the Foundry resource.

The team links its AWS account, then ships the change. On Bedrock the ID travels as a top-level `user_profile_id` body field, only on the models and endpoints that take it; elsewhere it can return a 400.